A cost estimator at an automotive parts plant sees two bids for the same clip that sit far apart. One supplier assumed a single approval document, and the other assumed a thick file of tests and plans.

The gap may come from the PPAP level. According to the supplier-quote-request skill of the Claude for Manufacturing plugin, PPAP is the automotive production-part approval package, submitted at a stated level, and "the level changes the cost materially." Level 1 is a warrant. Level 3 is a full package with dimensional results, material and performance test results, process flow, PFMEA and control plan. The skill says the PPAP level is not a detail, and it calls quoting the wrong level a real and unpleasant cost surprise, one of the more common ones. The PPAP clause in a quote request therefore states the submission level.